Two qualities will mark the organizations best placed to face AI-accelerated attacks, Anthropic predicts. One is agent deployments that are "architected for breach from day one." The other is fundamentals solid enough that AI-assisted scanning turns up fewer bugs to begin with. This is Anthropic's forecast, made on May 27, 2026, in the article "Zero Trust for AI agents."